**Annotated listing: an MCP OAuth credential, from the outer layer inward (Go)**

A vault in Claude Managed Agents holds the credentials that sessions use for MCP servers. The value below is the `Auth` field passed to `client.Beta.Vaults.Credentials.New` in the Go SDK, part of the `client.Beta` surface.

```go
auth := anthropic.BetaVaultCredentialNewParamsAuthUnion{
    OfMCPOAuth: &anthropic.BetaManagedAgentsMCPOAuthCreateParams{
        MCPServerURL: "https://mcp.slack.com/mcp",
        AccessToken:  "xoxp-...",
        ExpiresAt:    anthropic.Time(time.Date(2026, time.April, 15, 0, 0, 0, 0, time.UTC)),
        Refresh: anthropic.BetaManagedAgentsMCPOAuthRefreshParams{
            TokenEndpoint: "https://slack.com/api/oauth.v2.access",
            ClientID:      "1234567890.0987654321",
            Scope:         anthropic.String("channels:read chat:write"),
            RefreshToken:  "xoxe-1-...",
            TokenEndpointAuth: anthropic.BetaManagedAgentsMCPOAuthRefreshParamsTokenEndpointAuthUnion{
                OfClientSecretPost: &anthropic.BetaManagedAgentsTokenEndpointAuthPostParam{
                    ClientSecret: "abc123...",
                },
            },
        },
    },
}
```

**Outer layer: the server and the current token.** Choosing `OfMCPOAuth` marks the credential as an OAuth credential for an MCP server. `MCPServerURL` identifies that server, and `AccessToken` is the token itself. The expiry is a Go time value passed through `anthropic.Time`, and a later update of the credential expresses its new `ExpiresAt` the same way.

**Middle layer: refresh settings.** Three fields accept ordinary string literals: `TokenEndpoint`, `ClientID` and `RefreshToken`. `Scope` differs twice over. It needs `anthropic.String`, and it lists several scopes in one string with spaces between them, here `channels:read` and `chat:write`.

**Inner layer: the client secret.** It does not sit beside `ClientID`. It lives one level down, under `Refresh.TokenEndpointAuth`, where the `OfClientSecretPost` variant points to an `anthropic.BetaManagedAgentsTokenEndpointAuthPostParam` carrying `ClientSecret`.

Two URLs appear in the listing and serve different roles. The first names the MCP server, and the second names the OAuth token endpoint.